Front-loading, chunking and re-supplying critical information are the context-placement strategies taught in the Claude Academy course "AI capabilities and limitations". They address the context window, which is everything a large language model can pay attention to at the moment and which has a hard edge. The course also teaches learners to size up a task against the window before they start, so that they don't discover the limit in the middle of a conversation.